A developer at a property management company keeps a comparison table of the platform features behind the firm's maintenance-ticket agent. One standard column lists HIPAA eligibility, and he is tempted to fill it in tool by tool, guessing that simple file search might be treated differently from web access.

A single entry covers it. The ticket agent runs on Claude Managed Agents, which is in beta and is not eligible for HIPAA. That status applies to all Managed Agents sub-features, including the agent toolset, the built-in tools that Claude can use autonomously within a session. Whether the agent uses only `grep` and `read` or also has `web_search` enabled, the answer stays the same, and narrowing the tool configuration does not alter it. He writes "not eligible for HIPAA" once for Managed Agents and its sub-features.